**How Claude Desktop on 3P identifies a device**

On its first launch in third-party (3P) mode, Claude Desktop creates an identifier for the combination of device and OS user account. Nothing in the value names the user: it is random, with neither a name nor an email address inside. A sign-in to Claude or Claude Console from within the app makes it possible for Anthropic to connect the value with the account or its organization. The app stores the identifier in the application-data directory, in a file called `ant-did`.